Writing a multi-line message to an agent, or halting it mid-run, is done from the keyboard when a terminal is attached to a Claude Managed Agents session with the `ant` CLI (`ant beta:sessions connect`). Line breaks come from Ctrl+J or Alt+Enter. When the text is ready, it goes out as a `user.message` event on pressing Enter. To stop a running agent, the session needs a `user.interrupt` event, and the key that sends it is Esc.